# Questions admins ask before touching a Claude Enterprise MCP tunnel

**Does every MCP tunnel have to be migrated?**
No. Migration is needed in two cases: the tunnel runs a release that isn't supported, or it needs a later release than the one it has.

**Why not run the same procedure on every tunnel?**
The correct steps depend on what the tunnel currently runs, and a procedure meant for a different starting point can cut the tunnel off.

**Where do I find out what a tunnel runs?**
Open the tunnel's page under **Organization settings > Tunnels** (claude.ai/admin-settings/tunnels). Its sections, banners and tokens identify the starting point.

**The page has a Connect tokens section, with no Beta badge and no Beta token. What does that mean?**
The tunnel is on release 3.0.0 or later, so the standard upgrade to a new release applies.

**The page has neither a Connect tokens section nor a banner. What now?**
That tunnel is on the research preview, and the organization doesn't have access to MCP tunnels. Research preview access doesn't carry over. Ask your Anthropic account team for access, and look at the page again afterward to find the path.

**What does the standard upgrade involve?**
It has five steps, repeated for each install of the tunnel stack:

1. Verify the release.
2. Rebuild any images that you built yourself.
3. Prepare the new release.
4. Apply the change.
5. Test the tunnel with a tool call.

**Can I edit my configuration while I wait for verification?**
No. Leave every file unchanged until the release has passed verification.